A developer of a grant-writing assistant has spent an afternoon hunting a bug. One request lost the model's earlier reasoning, so she compared it with the request before. The diff shows no change in what had already been sent, the digests match, and the diagnosis names no pattern.

Under preserved thinking, the Claude API checks that the conversation before a replayed `thinking` block is unchanged, and a failure normally carries a pattern word such as `reserialized` or `media_stripped` that points to the edit. A drop or a 400 with no pattern, on a pair of requests where nothing sent differs, falls outside those cases. It is not a bug in her harness, the code that assembles and sends the requests.

The right step is to report the request id to Anthropic.